The `EnvironmentWorker` SDK worker, offered in Python, TypeScript and Go, is required for memory stores on a `self_hosted` Claude Managed Agents environment. Memory stores (public beta) are collections of text documents that persist across sessions. The worker downloads each attached store to `/mnt/memory/<store-name>/` and syncs it with the store on an interval. The `ant` CLI worker is no substitute, as it does not mount stores. Self-hosted environments on Claude Platform on AWS or on Claude Models on Google Cloud (Anthropic managed) do not have memory stores available.